Lena runs a nightly script that has Claude Code review dependency vulnerabilities with nobody at the keyboard, and she follows other work from her phone. After she chose **Ask each time** for **Switch models when a message is flagged** in `/config`, the script began stopping with refusals, and on her phone she couldn't rewrite a flagged message.

**Ask each time** normally pauses at a request that a safety classifier flagged and offers two options: switch to the fallback model, or edit the prompt and retry. Non-interactive mode and SDK integrations that can't show that prompt end the turn with a refusal instead, which explains her script.

The phone is a separate limit. In cloud sessions on the mobile app, editing and retrying is not supported. Lena can switch models there, or continue the session from a desktop browser or the desktop app.